**I got a 400 with `workspace_human_review_disabled` while submitting a batch to Claude. A 400 means my JSON is malformed, right? I've stared at my `requests` array for an hour.**

Not in this case. On the Claude API, when `POST /v1/messages/batches` returns HTTP 400 and `error.details.error_code` is `workspace_human_review_disabled`, the cause is the Workspace that the request belongs to. That Workspace has Human Review turned off, and creating a Message Batch isn't available there. The code describes a Workspace setting, so rewriting the `custom_id` values or the `params` objects in your body doesn't address it. Send the request from a Workspace that has Human Review on.